`claude-api`, the open-source Agent Skill, splits part of its Claude Managed Agents (beta) material into three groups. Language-specific docs explain creating persistent agents, starting sessions, streaming events and handling tool confirmations. Client patterns include lossless stream reconnect, the `processed_at` queued/processed gate, interrupt handling, file-mount pitfalls and credential handling. Deployment constraints state which platforms support Managed Agents, and they name the Messages API with tool use as the alternative on platforms that lack support.